**Screens, browsers, and pixels: a reference passage for Claude Opus 4.8**

Computer use is the capability through which Claude operates a computer while working from images of its screen. Claude Opus 4.8 supports it under two identifiers: the `computer_toolset_20260801` toolset and the `computer_20251124` tool version. A separate tool, the browser use tool, is meant for tasks that take place inside webpages, and Claude Opus 4.8 supports it as `browser_toolset_20260801`.

The size of the images sent to the model affects both performance and cost. Computer use on Claude Opus 4.8 functions across a range of resolutions, and these are the reference points:

* **2576px / 3.75MP** is the maximum resolution.
* **1080p** gave a good balance of performance and cost in internal computer use testing.
* **720p or 1366×768** costs less and still performs strongly, which suits workloads that are particularly sensitive to cost.

Consider a developer who automates data entry in a desktop application. That developer picks one of the two computer use identifiers and has good reason to begin at 1080p. If the job runs in high volume and spending is the main concern, 720p or 1366×768 becomes the candidate. A second developer, whose task happens entirely within webpages, can look at `browser_toolset_20260801`.

These resolutions are starting points, and the ideal settings for a given use case come from your own testing. Resolution is also not the only control. The effort parameter tunes Claude's intelligence against its token spend, and trying different effort settings can help adjust how Claude Opus 4.8 behaves in computer use work.